A grant writer at a community theater has outgrown her Claude Pro subscription during application season. The theater's treasurer has told her she can spend up to $100 a month, and she wants to know what that amount buys and how the allowance is counted.

Claude's Max plan fits that ceiling exactly. As Anthropic described it in the Claude changelog on October 30, 2026, Max is $100 a month and includes five times the Pro plan's usage. That multiple is measured over two windows: every five hours and every week. She gets five times Pro's usage within a five-hour period, and five times Pro's usage across the week. She should not confuse Max with Ultra, the plan formerly called Max 20x, which is $200 a month on the web and falls outside her budget.